**I'm making a checklist for the attach step of CMEK setup. We're a Legacy ZDR org. Is it only "attach the key," or is there more?**

There are three items. For an organization on legacy zero data retention (Legacy ZDR) on Claude Platform, the attach step of customer-managed encryption key (CMEK) setup has you:

- switch the workspace to **Standard data retention** (30 days)
- attach your key
- accept the data retention terms

The switch is needed because CMEK and Legacy ZDR can't share a workspace. Add a confirmation line ahead of these items: once the key is attached, data retention in that workspace can't be turned off. Your other workspaces keep Legacy ZDR.